**Keeping colleagues out of each other's saved sessions on a host**

Two engineers who connect to a Linux or macOS host under the same SSH account can each see the other's saved Claude Code sessions. Should one pick the other's session, the conversation is copied to the picker's device, and Claude Desktop goes on to write in a file that belongs to the colleague's work. Separate SSH users, one per person, are the precaution against this. It matters wherever `/resume` is available, meaning Amazon Bedrock deployments that meet its conditions on Claude Desktop 6.28899.6 or later.